# Which steps can be reversed when an EFS bucket is retired

A team winding down a customer-owned Amazon S3 bucket under Enterprise Frontier Safeguards (EFS, beta on Claude Platform) may want to know how late it can change its mind. The answer differs by step.

**After the last detach: reversible.** The bucket's status is `draining`, and attaching the bucket again is one of the two ways out of it. The other is deleting the External Storage, Anthropic's record of the bucket.

**After removal of the record starts: not reversible.** The first delete on a `draining` bucket returns a 400 `external_storage_in_use` error. When the External Storage then shows `status.removal_started` as `true`, the removal can't be undone, and the remaining job is to repeat the delete every few minutes until it succeeds. A value of `false` points to the error's message for what to do.

**After removing roles with Terraform: the roles can return.** The removal command in the Terraform file's header runs in that file's folder with the region and values from setup. It warns about `-target`, and its plan should list only `aws_iam_role` and `aws_iam_role_policy` resources before anyone types `yes`. A later apply recreates the roles.

**After deleting the CloudFormation stack: not by redeploying.** Deleting `anthropic-storage-<RoleDigest>` (or `anthropic-storage-<organization ID>` for fixed role names) keeps the bucket and its key, but deploying the template again doesn't bring Anthropic's access back. Contact the Anthropic account team before selecting that bucket.

While the roles are missing, no workspace should select the bucket. A successful save proves little on Claude Platform on AWS or with fixed role names, because Anthropic doesn't check a **Draining** bucket before the save and may be unable to write to it.